**Memo to a new teammate: our supplier-research team of agents**

You asked why the supplier report runs as a multiagent session in Claude Managed Agents (beta), where a coordinator agent delegates to subagents from its roster, the list of agents it may spawn.

The job is to read the catalogs and spec sheets of eight suppliers and compare them. That matches two things these sessions do well: researching several sources in parallel, and getting through a lot of reading without loading it into the coordinator's context. Each researcher works in its own thread, and only its report returns.

Expect a delay between asking and hearing back. A spawn returns immediately, and the researcher's report reaches the coordinator in a later turn.

The researchers cannot see anything the coordinator has discussed. All agents share the container's filesystem, but conversations stay separate. Every task therefore spells out three things: the paths (where the parts list is, where notes go), the constraints (which product lines count), and the report format (one table row per part).

Take care when you edit the web settings. A researcher's `web_search` and `web_fetch` calls answer to three sets of lists together:

1. its own `allowed_domains` and `blocked_domains`,
2. the lists of every agent that called it,
3. the coordinator's current lists.

Allow-lists intersect and block-lists are combined as a union, so handing work to a subagent never opens a site that the coordinator's lists close. In practice, when we onboard a ninth supplier, add its domain to the coordinator's allow-list as well as the researcher's. A domain listed only on the researcher drops out of the intersection. The rule we follow is that each roster agent's `allowed_domains` stays a subset of the coordinator's.